**I assumed the Claude Console's output token rate limit chart shows an hourly average. Is that right?** *Our app generates long reports, and I need to know how near the ceiling we get.*

It shows a maximum, which suits your question better than an average would. On the Claude Console **Usage** page, the **Rate Limit - Output Tokens** chart has two metrics: the hourly maximum output tokens per minute, and your current rate limit for output tokens per minute. Both are drawn for a given rate limit, for example per model, so look at the model that writes your reports. The gap between the hourly maximum and the limit is your output headroom. Input tokens have a separate chart on the same page.